A skill entry such as `{"skill_id": "pdf", "type": "anthropic", "version": "latest"}` shows up in a `skills` list in Anthropic's sample response for the beta Claude Messages API. That list, an `expires_at` timestamp and an `id` together make up the `container` object. The counts `cleared_tool_uses` and `cleared_input_tokens` live elsewhere in the same response: they belong to an entry of type `clear_tool_uses_20250919` in the list at `context_management.applied_edits`.